With a stopwatch wrapper around every call, the developer of a debate-practice app tries to guess which rebuttals came back accelerated. Short replies make the timings useless.

No guessing is needed. When fast mode is requested with `speed: "fast"`, the Messages API response states the speed that served it in `usage.speed`, beside the token counts. The value is `"fast"` or `"standard"`:

```json
"usage": {"input_tokens": 8, "output_tokens": 12, "speed": "fast"}
```

The Python SDK exposes it as an attribute:

```python
client = anthropic.Anthropic()

response = client.messages.create(
    model="claude-opus-5-5",
    max_tokens=1024,
    speed="fast",
    messages=[{"role": "user", "content": "Rebut: homework should be banned"}],
)

print(response.usage.speed)  # "fast" or "standard"
```

That field describes a single response. When the question grows to how much fast mode the whole organization uses and what it costs, the Usage and Cost Analytics API is the tool for it.